**Token counting: three async items in the count**

Token counting on the Claude API accepts conversations that use async tools and applies the same rules as a Messages request. Three async-related items are included in a count. The first is the wait tool, which Claude calls to pause for a pending result. The second is the short text that the API itself adds to running results and late results. The third is any call that Claude still receives after a compaction summary.